**Turning a multi-step check into one command for Claude**

Some projects can only be checked by running several commands in order and knowing details of the environment. To make such a check usable by Claude, wrap the steps in one target that returns a non-zero exit code when something fails, for example `npm test` or `make test`. Claude also needs to know the commands and what success looks like. Claude Academy's AI-native SDLC playbook puts both in the instruction file CLAUDE.md: its Commands section names every command and shows a sample healthy output for each.